**We're porting a Messages API app to Claude Managed Agents. How do we carry over our thinking config, or turn thinking off for one simple agent?**

Neither is something you configure there. In Managed Agents, thinking (Claude reasoning through a problem before it answers) is always on, and Managed Agents chooses the thinking configuration itself. An agent definition has no `thinking` field, so the setting from your old requests has no place to go; leave it out of the port.

This differs from the Messages API, where `thinking` is a request parameter: thinking is on by default there, and `thinking: {"type": "disabled"}` turns it off on models that accept that value. Managed Agents offers no such field.